**Handoff memo: state of our local MCP tunnel experiment**

Dana, here is where things stand as you take over.

**Scope.** We are trying MCP tunnels, the Claude Platform research preview that lets Claude call a private MCP server. I followed the quickstart, which pairs Docker Compose with manual credential provisioning as the shortest route to a local test. When we plan production, the guides to read are Deploy with Helm and Deploy with Docker Compose.

**Still to do in the Claude Console.** The tunnel shows a **Needs certificate** badge next to its name. On the tunnel detail page, click **Add certificate** and upload our certificate authority's certificate, `data/ca.crt`. Pasting its contents works as well, and the badge then disappears.

**Already written.** `docker-compose.yaml` uses three images. The proxy (`us-docker.pkg.dev/anthropic-public-registry/images/mcp-proxy`) and `cloudflare/cloudflared` are each pinned by sha256 digest. All volumes are read-only mounts, and every service restarts under `unless-stopped`. The third service is the sample server:

```yaml
hello-mcp:
  image: python:3.13-slim
  working_dir: /app
  volumes:
    - ./hello_server.py:/app/hello_server.py:ro
  command: sh -c "pip install --quiet mcp && python hello_server.py"
  restart: unless-stopped
```

The `mcp` package is installed at container startup, just before the script runs.

**The script.** `hello_server.py` is Python. It starts with `from mcp.server import MCPServer` and creates `mcp = MCPServer("hello-server")`. One function, `hello(name: str = "world") -> str`, is decorated with `@mcp.tool()` and returns `f"Hello, {name}!"`. The last line starts the server:

```python
mcp.run(transport="streamable-http", host="0.0.0.0", port=9000, stateless_http=True)
```